**Q: What do AI analytics agents get wrong most often when they're pointed at a company's data warehouse?**

Anthropic's data team addressed this in its June 3, 2026 article "How Anthropic enables self-service data analytics with Claude," written by Josh Cherry, Clement Peng, Johanne Jiao, Justin Leder and Chen Chang. According to the authors, by far the most common failure is that the agent cannot map a concept to the single correct table, column and metric definition. Their example is a request for "revenue for product X." The usual cause is that the warehouse holds multiple plausible candidates for that concept, each implemented in a subtly different way, and the agent is unable to single out the correct one among them.